**The three-part eval estimate**

The pilot-based estimate for an eval of a Claude-powered app consists of three figures computed from the rows of a trial run:

- **Tokens per case:** measured input plus output, with the judge's input and output added if a model does the grading, reported as `min / median / max`.
- **Dollars per full run:** tokens multiplied by the per-token prices of the app's provider.
- **Wall-clock per full run:** the pilot's end-to-end time scaled to the full case count.

The token figure shows the spread because a mean alone conceals it.